**Q: Which region does Claude Code use for the 5.6 models on Google Cloud's Agent Platform? I only ever configured one for 5.5.**

It reuses the one you configured. Claude Code 2.1.354 (December 21, 2026) changed Claude Opus 5.6 and Claude Sonnet 5.6 on Google Cloud's Agent Platform to use the region set for the 5.5 models. If that region lacks the 5.6 models, Claude Code stays on 5.5, which can explain why an updated install still shows the older version.

You can override the inherited region with a per-model environment variable. `VERTEX_REGION_CLAUDE_5_6_OPUS` is the one for Opus 5.6, and `VERTEX_REGION_CLAUDE_5_6_SONNET` is the one for Sonnet 5.6.